**Trying to bundle a reminder, a `tool_removal` block and `output_config` into one self-clearing system message. Allowed?**

No. In the Claude Messages API, a turn-scoped system message (`clear_at: "next_user_message"`, in beta with the `mid-conversation-system-clear-at-2026-08-21` header) carries text only: its `content` is a string or one or more `text` blocks. Adding `tool_addition` blocks, `tool_removal` blocks or `output_config` returns a 400 error, for example:

```text
messages.3: a turn-scoped system message supports text blocks only (clear_at: 'next_user_message')
messages.3: output_config is not permitted on a turn-scoped system message (clear_at: 'next_user_message')
```

Split the bundle. The reminder text stays in the turn-scoped message, while the tool change (itself a beta feature) and `output_config` go in a separate `role: "system"` message that has no `clear_at`.